A conference-organizing tool hands speaker-bio writing to a subagent in Claude Managed Agents. The organizer's dashboard shows the main agent's words appearing live, but the card for the bios shows no live text. The developer has been listening only to the session-level stream.

A subagent's previews appear on that subagent's own thread stream. Event deltas (beta, header `managed-agents-2026-04-01`) are the incremental previews involved, and two endpoints accept their `event_deltas[]` parameter:

- Session-level stream: `GET /v1/sessions/{session_id}/events/stream`
- Session thread stream: `GET /v1/sessions/{session_id}/threads/{thread_id}/stream`

To fill the bios card, the tool opens the second endpoint with the subagent's `thread_id` and opts in there:

```text
GET /v1/sessions/{session_id}/threads/{thread_id}/stream?event_deltas%5B%5D=agent.message
```

Each connection opts in separately, so the parameter on the session-level stream does not carry over. The brackets are written as `%5B%5D`, which is safe in a shell.